The "screen requests and replies" guardrail puts a lightweight model on both directions of traffic in a non-promptable Claude Platform offering, one whose limits are enforced by the product. That model checks what end customers send and also what Claude returns. Anything falling outside the task gets declined. Anthropic's guide "Mitigate jailbreaks and prompt injections" shows how to check the incoming side.